A customer-survey analytics team has its own signing service producing JWTs and publishing public keys. What remains unclear to them is how Anthropic would come to trust those keys, and someone proposes emailing the key file to support.

Workload Identity Federation is the Claude Console feature for this job. There, the team's Claude organization registers its identity provider, so that Anthropic accepts JWTs signed with the team's keys. In Claude Platform OAuth, which is in beta, "identity provider" means the service in the team's own infrastructure that signs short-lived JWTs for the back end and publishes public keys as a JSON Web Key Set (JWKS).

Registration matters because `auth.claude.com` checks each client assertion, the JWT that authenticates an OAuth app, against the keys registered for its issuer. A failed check at the pushed authorization request or token endpoint returns `invalid_client`, and the app's **Client authentication history** in the Claude Console names the check that failed.